Existing rounds of an eval hill-climb, meaning the iterations already run on a Claude-powered app against its fixed eval, do not carry over by default once the rubric is changed mid-run. Their standing is settled in a set order: everything is graded again, the shift between old and new grades is measured, and then a decision is made with the user about whether those rounds still stand.